When three winners are picked in sequence, each scored on the very data that selected it, their combined gain looks larger than it is. For that reason, the per-round scores from a Claude cost-reduction search should not be reported as the outcome. The figure to report comes from a last run that tests model, prompt and effort together against the quality-band, cost-margin and mechanism gates. That run is called the joint confirm.